On the Compliance API's `ccr_agent_proxy_credential_rotated` activity, which records the replacement of a Claude Code agent proxy credential's secret material, four fields describe the swap. `credential_id` is the replacement credential, and `previous_credential_id` is the credential that was replaced. `destinations_repointed` is the number of agent proxy destinations that referenced the old credential and now reference the replacement; `rules_repointed` is the same count for agent proxy rules. An abridged entry with sample counts:

```json
{
  "type": "ccr_agent_proxy_credential_rotated",
  "credential_id": "apc_01HX...",
  "previous_credential_id": "apc_01HX...",
  "destinations_repointed": 1,
  "rules_repointed": 3
}
```